**Q: First-time contributor to anthropic-sdk-rust here. If I run the test suite the normal way, it won't hit the live API, will it? And what should I run before pushing?**

You're right that it won't. According to the repository's CLAUDE.md, nothing in a default test run calls a real endpoint. A test that does call one is skipped unless an environment variable turns it on.

Before pushing, run the two scripts that CI runs:

```
./scripts/lint
./scripts/test
```

While you work, it is fine to call the tools behind those scripts directly for a quick, targeted check. The scripts themselves are still what the CLAUDE.md asks you to run before you push.